**A chat assistant and a ticket updater share the same kickoff**

One agent on Claude Managed Agents sits behind a chat surface and handles whatever people ask next. Another goes through a ticket system and updates records. Neither yields a single artifact for a rubric to grade, so `user.define_outcome`, the kickoff built for one deliverable, is the wrong fit. The same holds for any conversational session or ongoing stream of requests. Start these sessions with `user.message`.